**Q: Does a fallback retry see what Claude Fable 5.2 was thinking earlier in the conversation?**

A: Only if the model that handles the retry can read those thinking blocks. The Claude API treats a retry on one of Claude Fable 5.2's permitted fallback targets the same way as any turn that runs on another model. Being a permitted target earns no exemption. Reasoning from Claude Fable 5.2 survives a move to Claude Mythos 5.2 or Claude Opus 5.6, and the API removes it for turns on every other model. The request still succeeds, and the dropped blocks aren't billed. To see which blocks were removed, send the `thinking-binding-controls-2026-08-01` beta header and read the `input_transformations` array in the response.